**Three shortcuts in a drone-survey plan**

A drone-survey company wants Claude to keep talking with field crews while aerial photos are stitched into a map, which takes a while. The draft plan has an SDK helper run the tool loop, sends the backlog as bulk jobs, and summarizes long chats on request.

Async tools on the Claude Messages API fit the slow stitching step, because Claude can carry on while a call is still running. All three shortcuts have to go, though, since these features are not available with async tools:

* Tool runner (SDK)
* Batch processing
* Compaction on demand, requested with the `compaction` parameter

With the tool runner ruled out, the developer calls the Messages API directly and writes the async tool loop in the company's own code. For long chats, compaction at a token threshold (the `compact_20260112` edit) is supported.